`computer_20250124` is a version of the computer use tool for the Claude API, released on February 24, 2025. Its new command options included `hold_key`, `left_mouse_down`, `left_mouse_up`, `scroll`, `triple_click` and `wait`. Unlike the bash and text editor versions released with it, this tool required a beta header:

```
computer-use-2025-01-24
```